DoorDash started using AI in coding interviews pretty early, according to Boris Cherny, the creator of Claude Code at Anthropic. He raised the point in his Office Hours conversation with DoorDash co-founder and CTO Andy Fang, adding that he thought DoorDash had done so even before Anthropic did. The remark introduced his question about how DoorDash finds people who enjoy experimenting and succeed in this kind of environment.